**Extended thinking on Claude Opus 4.6 and Claude Sonnet 4.6**

Extended thinking is the Claude API mode that a request turns on by setting `thinking.type` to `"enabled"` and giving a fixed thinking budget in `budget_tokens`. Claude Opus 4.6 and Claude Sonnet 4.6 continue to accept this setting, and such requests succeed. The mode is deprecated on both models, however, so these requests should migrate to adaptive thinking, which uses `thinking.type` set to `"adaptive"` and takes its depth from `output_config.effort`.